**Workshop exercise: mark up a request specification for Claude Fable 5.2**

A colleague drafts this specification for a coding agent that calls `claude-fable-5-2` on the Claude API. Find the problem in each line before reading the solutions.

1. Set `tool_choice` to type `any` on the first turn so that the agent must begin with a tool call.
2. Send `top_k` and `temperature` with every request.
3. Turn thinking off for simple turns.
4. Every ten turns, rewrite earlier messages to tidy their wording.

**Solutions**

*Line 1.* This is forced tool use, and Claude Fable 5.2 answers it with a 400 error. Type `tool` fails in the same way.

*Line 2.* Delete the line. Requests to Claude Fable 5.2 should omit `temperature`, `top_p` and `top_k`. Some values of these sampling parameters return a 400 error, and the Sampling parameters documentation says which.

*Line 3.* The requirement can't be met. Adaptive thinking, where the model decides how much to think, is the sole thinking mode on Claude Fable 5.2 and can't be disabled. The line should instead name a level for the effort parameter, which controls thinking depth.

*Line 4.* Changing earlier turns invalidates thinking blocks, the blocks that carry the model's thinking. The author should consult the preserved thinking documentation before keeping this step.

**Discussion question:** which lines involve settings known to return a 400 error on Claude Fable 5.2? Lines 1 and 2. Line 1 fails with either forcing type, whereas line 2 fails for certain values only.